**One edit, every channel**

Sofia administers her company's Slack workspace. Two channels, support and platform, both ask Claude about the same GitHub repository, and both saw it adopt a new convention on the same day. Nobody had changed either channel's setup.

In Claude Tag, repository-level guidance lives in the repository itself: `CLAUDE.md`, `.claude/CLAUDE.md`, `.claude/rules/*.md`, and the skills in `.claude/skills/`. They load when Claude clones the repository into a session. Anyone with write access to the repository can edit these files, and they reach every Claude Tag session that works in that repository, from any channel. Sofia should look at those paths for a recent edit. When her teams want a convention to apply wherever the repository is used, those files are the place to put it.